# Reference card: rules for prefilled requests on Claude 4.5 and earlier models

A prefill is an `assistant` message that the developer writes and puts at the end of `messages` in a Claude Messages API request. This Python SDK call is a valid one for Claude Opus 4.5:

```python
import anthropic

message = anthropic.Anthropic().messages.create(
    model="claude-opus-4-5-20251101",
    max_tokens=1,
    messages=[
        {
            "role": "user",
            "content": "Which planet is largest? (A) Mars, (B) Jupiter, (C) Venus",
        },
        {"role": "assistant", "content": "The answer is ("},
    ],
)
```

The prefill stops just ahead of the option letter, so Claude Opus 4.5 writes the letter first. The response's `text` holds only that letter, and `stop_reason` is `max_tokens` because generation is cut off after one token. Longer answers call for a larger `max_tokens`.

Three changes to this request alter the outcome on Claude 4.5 and earlier models:

| Change | Outcome |
| --- | --- |
| The prefill ends in whitespace, as in `"The answer is "` | 400 error |
| The request adds `output_config.format` (structured outputs) | 400 error |
| The request sets `thinking.type` to `enabled` (extended thinking) | No error, but thinking is treated as off and no `thinking` block comes back |

Each 400 error names its cause in its `message`, which is the way to tell the first two rows apart. The third row raises nothing, so the missing `thinking` block is the visible symptom.

**Model status.** On Anthropic-operated platforms, Claude Opus 4.5 is deprecated and Claude Sonnet 4.5 is retired, and requests to a retired model fail. Partner-operated platforms run their own retirement schedules. The replacements recommended for these two models don't accept a prefill, so the pattern above can't be carried over to them.